**How is the Google Cloud address for Create External Key put together? It looks much longer than the usual Claude API URL.**

On Google Cloud (Anthropic managed), you POST to:

```
https://claude.googleapis.com/v1/projects/$ANTHROPIC_GOOGLE_CLOUD_PROJECT/locations/global/claudeOrganization/invoke/v1/organizations/external_keys
```

Read it from left to right. The host is `claude.googleapis.com`, followed by your project in `$ANTHROPIC_GOOGLE_CLOUD_PROJECT`, the location `global`, and the segment `claudeOrganization/invoke`. The ordinary Claude API path, `/v1/organizations/external_keys`, is appended at the end, which is why `v1` shows up twice. The call is the beta Create External Key operation, and it creates an external key config, a CMEK record of a KMS key that belongs to your organization.